A pull request at a music licensing company carries the title "temporary: disable address checking so Claude can reach the rights database." The reviewer declines it and proposes something narrower.

The database tool is a Model Context Protocol (MCP) server behind an MCP tunnel in Claude Enterprise, and the tunnel's proxy logs `IP validation failed`. That error isn't a reason to turn the check off: IP validation should stay on.

The reviewer has the author look up what the server's hostname resolves to, for example with `dig +short docs-mcp.example.corp`, on the proxy's host or from a pod in the cluster on Helm. If that address is legitimate, the team allows another address range and applies the change. If it isn't, no range gets added. Research preview tunnels follow this guidance on release 3.0.0 or later.